**Q: I'm new to this. What is a "telemetry destination" in the Claude API? I assumed each workspace had exactly one.**

Destinations belong to an organization, and a workspace isn't limited to one. In the Claude API (beta), a telemetry destination is an OpenTelemetry destination, returned as a `BetaTelemetryDestination` object whose `type` is `telemetry_destination`. It bundles four things:

- an OTLP/HTTP endpoint that receives the data
- the request headers sent with every delivery to that endpoint
- what the exported spans contain
- which workspaces it covers

A workspace's spans go to every enabled destination that covers that workspace. If two enabled destinations both cover the same workspace, each of them receives its spans. A disabled destination receives no deliveries.